A code-migration utility in C# asks Claude to rewrite large legacy modules in a single pass, and the answers can be very long. While raising the output ceiling, its author went hunting for a special header and started switching `using` lines to the beta types, assuming that long replies were still experimental.

None of that is required on Claude 4+ models, where 128k output is native. No `output-128k-*` beta header is needed and neither is the beta namespace. In Anthropic's C# SDK the request stays on `client.Messages`, with the types from `Anthropic.Models.Messages`. Two things matter: the output limit, `MaxTokens`, is set to 128000, and the request goes through the streaming path, which delivers the reply as it is generated.

```csharp
new MessageCreateParams {
    Model = "claude-opus-5-6",
    MaxTokens = 128000,
    Messages = [new UserMessageParam { Content = "Rewrite this module" }],
}
```